**Before and after: one JSON block through a database migration**

This walkthrough follows raw Messages API JSON for an agent that uses Claude's async tools. The `migrate_db` call was answered immediately with its first running result. Claude's next response was cut off by `max_tokens` during a tool call and was left out of `messages`, so the conversation ends here:

```json
{
  "role": "user",
  "content": [
    { "type": "tool_result", "tool_use_id": "toolu_09", "status": "running", "content": "Migration 54 started" }
  ]
}
```

**Event A: the migration reports 10 of 25 tables.** The message stays exactly as shown. A second block for `toolu_09` is ruled out, since each call gets one result per message. Editing the block is wrong as well, because a first running result shouldn't carry output. The default is to keep waiting and put the table count in the final result.

**Variation: the count can't wait.** The application sends the request again and lets Claude respond. The count then goes out as a late result, a further `tool_result` for the call, after that response.

**Event B: with the message still unchanged, the migration finishes.** The final result takes the block's place by itself, and the migration number is carried over so that the work remains identifiable:

```json
{
  "role": "user",
  "content": [
    { "type": "tool_result", "tool_use_id": "toolu_09", "content": "Migration 54: 25 of 25 tables migrated" }
  ]
}
```

Keeping the old text above the outcome in a single block would pass, as the API accepts that form for a final result. It is still the weaker choice. Any wording there that describes the work as ongoing can lead Claude to call `wait`, the tool that it uses to pause for results, and leave the outcome unreported.